Setting aside 1-2 hours each week, ideally on Friday afternoon, gives a researcher time for strategic evaluation (Level 2) alongside the daily experiments, coding and analysis of Level 1. Once a month comes a field review of new papers and seminars (Level 3), and once a quarter a career check-in with a mentor (Level 4). This is the recommended schedule in Phase 2, "Establish Your Rhythm", of Decision Tree Navigation, a skill in Anthropic's bio-research plugin.